**Q: I'm new to this and have never written a database query. How would Claude Science get me an answer out of a scientific database?**

Anthropic's Claude Science ships a library of pre-built Python skills that allow Claude to access certain major open scientific databases, provided the skills are enabled. With a skill turned on, you ask your question in plain language. Claude then writes the query, executes it against the source of record (the database itself), and returns results with provenance, so the origin of the results comes along with them.

Two limits apply: the skills work only if enabled, and they cover certain major open databases. Information about network domains, connectors, and skills can be found in Claude Science's Settings.